Hoping for deeper results, the author of a crossword generator changes the model and effort settings in a parallel review script and reruns it. The output is identical and arrives almost instantly. Later, fixing one typo in a task description makes that task run again in full.

The script follows Claude Platform's orchestration mode example in Python, which stores subagent results in a journal, a local JSON file, under this key:

```python
key = hashlib.sha256(prompt.encode()).hexdigest()
```

Only the prompt text is hashed. The example's `MODEL = "claude-opus-5-6"` and `EFFORT = "xhigh"` play no part in it, so editing either constant leaves old entries matching. Rewording works in the opposite direction: any difference in the prompt yields another hash and therefore a cache miss.

To compare settings on unchanged prompts, delete the journal file before the rerun.